**Do I need a second workload identity provider if I want one Claude Tag connection that uses a service account and another that doesn't?**

No. Claude Tag lets you connect the same Google Cloud workload identity provider more than once, for example once with a service account and once without. Run **Connect a Google Cloud identity** again with the same **Workload identity provider** value.

One rule applies: no two Google Cloud connections in one bundle may share a host under **Allowed hosts**. If the first connection lists `storage.googleapis.com`, a second connection in that same bundle can't list it as well. The rule covers connections within one bundle, and each connection applies wherever its own bundle applies, so choose the bundle from the **Access bundle** list with that in mind.